**We're planning five organizations in Claude for Government, one per office. Do I need to set up single sign-on five times?**

No, once is enough. All organizations in a Claude for Government tenant, meaning your agency's overall deployment, share the tenant's single sign-on connection. You configure identity one time and every organization uses it. A tenant administrator makes that connection on the Identity and access page. Each of your five organizations still keeps its own owners, members, seat assignments, and configuration, and routing rules decide which organization each person joins.